**No tool execution until the schema check passes**

An application that shows a code block while Claude is still generating it as a tool argument is looking at text the server has not inspected. That text must not be used to run the tool until the client has parsed it and confirmed that it matches the tool's input schema. The setting responsible is `eager_input_streaming: true`, which removes the Claude API's validation and coercion for that tool on streamed requests. Claude Opus 5.6 and Claude Sonnet 5.6 keep checking tools that combine it with `strict: true`.